**I've heard the Zoom plugin's Team Chat skill has separate guidance for going to production, including putting the app behind Nginx. Is that so?**

Yes. For production deployment of a Zoom Team Chat integration, the build-zoom-team-chat-app skill refers you to its Deployment Guide, the file `concepts/deployment.md`. According to the skill, the guide covers three topics: Nginx reverse proxy setup, base path configuration and OAuth redirect URI setup. The ngrok tunnel that the skill also describes is presented for local development. The skill belongs to the partner-built Zoom plugin in Anthropic's knowledge-work-plugins GitHub repository.